**Q: My understanding is that the NIH/FDA template in the anthropics/healthcare clinical-trial-protocol skill forbids more than one primary endpoint. Our device study has two. Is that a violation?**

No, the template does not forbid it. Its advice is that there should generally be just one primary endpoint, one that gives a clinically relevant, valid and reliable measure of the primary objective, which is the trial's main question. Additional primary endpoints may require an adjustment to the sample size calculations and the p-value threshold, but the template says this is not always the case. Its example fits your situation: many trials of medical devices have primary endpoints for both safety and effectiveness. The skill's README also warns that its generated protocols do not substitute for professional biostatistician review.